Priya runs platform engineering at a logistics company. Her team retired a nightly deployment bot, but its non-human identity still exists in the company's Anthropic organization, and she wants to retire that too.

The Claude API's Archive Service Account endpoint does this. A service account is a named non-human identity within an organization, and it is archived with a POST request:

```
POST /v1/organizations/service_accounts/{service_account_id}/archive
```

The one path parameter, `service_account_id`, is a string holding the ID of the service account to archive, such as `svac_01SDCCSbTxrXDpWc1phhtcfK`. Priya puts the bot's ID there and authenticates with an OAuth access token that has the `org:admin` scope, because Admin API keys are not accepted. If a live (non-archived) federation rule still targets the bot's service account, the request is rejected with HTTP 400 until that rule is archived or given a different target.